**Do I need to provision a worker or a Docker host to run the scripts Claude writes with the code execution tool?**

No. Code execution on the Claude API is a server-side tool. When a supported model such as `claude-opus-5-6` issues a Bash command or a file operation, the API carries it out in a sandboxed container and hands the output back to the model within that same request. Your application doesn't run the code, and it doesn't reply with `tool_result` blocks for those calls.

One case changes the timing. If the model also calls one of your client tools (tools that your own application runs), the code execution result is held back and shows up in a later response, once you have returned `tool_result` blocks for the client tools.